A community radio station's volunteer coder wants an Anthropic-hosted agent that drafts weekly playlists. He is unsure which setup decisions come first, and later he would like a second opinion on the settings that does not alter anything.

The `claude-api` skill has one subcommand for each stage of working with Claude Managed Agents (beta), Anthropic's hosted surface for server-managed stateful agents:

```text
/claude-api managed-agents-onboard
/claude-api managed-agents-secure
```

`managed-agents-onboard` is an interview-driven walkthrough for setting up a new Managed Agent, so he works through the setup by answering questions.

`managed-agents-secure` checks an agent's settings against the "Secure your Managed Agents deployment" guide. The check is read-only, so it leaves the settings as they are. This second subcommand is part of the skill bundled with Claude Code, which is where he should run it.